Every time Amara's team mocks up a new screen, she pastes in color values and describes their buttons by hand so that the result looks like their product. She leads the component library and already has all of it in code.

Claude Design, the feature for creating designs and prototypes by chatting with Claude, can build with a design system, meaning a team's styles, fonts and components. The way to sync one is a command run from Claude Code:

```
/design-sync
```

The command pulls in the design system, so what she builds in Claude Design starts from her existing components. It differs from `/design`, which creates a design. Once the sync is done, she can name components in her requests, such as "Use the Primary Button component." An import is only as good as its source, so a messy codebase will show in the output.